# Design note: where credentials go wrong around the Claude apps gateway

A Claude apps gateway deployment moves credentials in two directions. The gateway authenticates to its upstreams, the providers that serve model requests, and Claude Code authenticates to the gateway with a session token. Three design choices prevent known failures.

## Amazon Bedrock on EC2

A containerized gateway on EC2 can't reach instance metadata while IMDSv2 keeps its default hop limit of 1. All Bedrock requests then return 502, and the log reads `Could not load credentials from any providers`. The limit can be raised in the launch template or with this command:

```bash
aws ec2 modify-instance-metadata-options --instance-id <id> --http-put-response-hop-limit 2
```

Because the new limit covers every container on that instance, ECS task roles are the preferred design where available. A dedicated gateway instance is the alternative.

## Google credentials of type `external_account`

Such a credentials file has a `credential_source` that points to a token. The warning `upstream <name>: Google issued an access token that expires in <N>s` means requests will work until that access token expires and will then fail, unless the source token was renewed first. A process that writes the token to a file should replace it more than five minutes ahead of its expiry.

## Telemetry headers in Claude Desktop

Setting `otelHeadersHelper` in a machine's managed settings conflicts with the gateway's telemetry relay. In a Claude Desktop session on that machine, Claude Code sends the helper's `Authorization` header where the session token should be. The audit log records `auth.denied` with `reason: invalid_token` on `/v1/logs` or `/v1/metrics`. Remove the helper from those settings. When Desktop bundles a Claude Code version before v2.1.307, an `Authorization` header in `OTEL_EXPORTER_OTLP_HEADERS` or a per-signal form of it produces the same denial, and that variable must be removed.